Checking a provider, confirming diagnosis codes and finding the applicable coverage policy are three lookups a payer needs when reviewing a prior authorization request. Provider credentials go to the NPI MCP, ICD-10 code validation and details go to the ICD-10 MCP as one batch call, and the policy search goes to the CMS Coverage MCP. All three connectors are queried in parallel by Subskill 1, Intake & Assessment, in `prior-auth-review-skill`, the Prior Authorization Review Skill published in anthropics/healthcare.